**We're on Claude Enterprise, so I assumed smart reports would already be running. Why can't I find any?**

Having the right plan isn't enough. Smart reports, which analyze how a team uses Claude, are offered on Claude Enterprise plans, but the feature starts out switched off. It has to be turned on in your organization's settings before anyone can use it. Also check that your setup is eligible: an Enterprise organization can't use smart reports if it has customer-managed encryption keys (CMEK), a HIPAA configuration, or a hybrid deployment that runs inference on its own cloud provider.